**Q: My assumption is that Anthropic's wage-hour-qa skill avoids answering from memory because wage rules move too fast and differ by state. Have I got that right?**

Yes. The wage-hour-qa skill in the employment-legal plugin (anthropics/claude-for-legal) gives exactly that reason: wage-and-hour thresholds, exemption criteria and final-pay timing change frequently and vary meaningfully by state, so it does not state rules from memory. Its stated purpose starts from the premise that "It depends" is true but unhelpful. The aim is a jurisdiction-specific answer grounded in researched, cited primary sources, along with a flag whenever a question is close enough to need human judgment.